# Lecture notes: whose message comes last?

With async tools on the Claude Messages API (available on models that support them), one tool call can receive several results over time: a running result first, a late final result afterward. A program therefore has to decide where in the conversation each new result belongs.

Anthropic's Python tutorial begins the history with a single request from the user:

```python
messages: list[MessageParam] = [
    {
        "role": "user",
        "content": "Run the tests of the api package and tell me what failed.",
    }
]
last_results: dict[str, ToolResultBlockParam] = {}
```

From then on, only two helpers write to it, and both obey the async tools rules for sending a late result. `add_response` records what Claude said as an `assistant` message. `add_results` records a list of `tool_result` blocks as the content of a `user` message.

```python
def add_response(content: list[ContentBlock]) -> None:
    if content:
        messages.append({"role": "assistant", "content": content})
        last_results.clear()


def add_results(results: list[ToolResultBlockParam]) -> None:
    if last_results:
        messages.pop()
    for result in results:
        last_results[result["tool_use_id"]] = result
    messages.append({"role": "user", "content": list(last_results.values())})
```

The deciding question is whether Claude has responded since the latest results. If it has, the results start a new `user` message. If it hasn't, they belong in the existing results message, and a call that already has a result there gets the newer one in its place. The dictionary's `tool_use_id` key produces that replacement.

An empty response counts as no response. The `if content:` test fails, nothing is appended, and `last_results` stays filled while the loop carries on. The following `add_results` call pops the old results message and appends a merged version, so no second results message appears.